**A comment after a rule makes it disappear**

Priya, a data engineer, likes to annotate her configuration. She typed a reminder directly after one of her permission rules in a Claude Code settings file, following the closing parenthesis, and the rule stopped having any effect.

Claude Code permission rules have two valid shapes: `Tool`, a bare tool name, or `Tool(content)`, a tool name followed by content in parentheses. The rule must end at the closing parenthesis. When text trails that parenthesis, or when one of the two parentheses is missing, Claude Code skips the rule and reports it as a "Malformed Tool(content) rule".

```text
Bash(ls) x     skipped: text after the closing parenthesis
Bash(ls *      skipped: closing parenthesis missing
Bash(ls *)     valid
```

Priya removes the trailing reminder so that the rule finishes at `)`. Before v2.1.260, Claude Code reported the unmatched-parenthesis case as `Mismatched parentheses`.